**Ordering a tool result, a cache breakpoint and a reminder**

When a Claude API request must return tool output, mark a cache breakpoint and add a note for this turn only, the order is fixed. First comes the user message with the `tool_result`, which carries the `cache_control` marker. The note follows it, holds nothing but text and takes no marker of its own:

```json
{"role": "system", "clear_at": "next_user_message", "content": "Quote the error line in your reply."}
```

This is a turn-scoped system message, available under beta `mid-conversation-system-clear-at-2026-08-21`. Appending it changes nothing earlier, so models with preserved thinking, such as Claude Mythos 5.2, keep their prior reasoning. Sonnet 5.5 should not get one after each tool result.